A finance developer writing Python to fill a spreadsheet needs a margin formula to point at the right two lines. The datapack-builder skill in the investment-banking plugin of Anthropic's financial-services repository recommends storing each row number at the moment the data is written, then referencing the stored numbers in formulas:

```python
revenue_row = row
write_data_row(ws, row, "Revenue", revenue_values)
row += 1

ebitda_row = row
write_data_row(ws, row, "EBITDA", ebitda_values)
row += 1

margin_row = row
for col in year_columns:
    cell = ws.cell(row=margin_row, column=col)
    cell.value = f"={get_column_letter(col)}{ebitda_row}/{get_column_letter(col)}{revenue_row}"
```

For complex models, the skill recommends a dictionary that maps line item names to row numbers:

```python
row_refs = {
    'revenue': 5,
    'cogs': 6,
    'gross_profit': 7,
    'ebitda': 12
}

margin_formula = f"=B{row_refs['ebitda']}/B{row_refs['revenue']}"
```

Both forms name the line being used. The skill prefers them to relative offsets, which break silently when rows are added or removed.